Oluwaseun looks after the Microsoft Foundry resources at an insurance software firm. His developers never chose a model in Claude Code and relied on whatever it picked. After an update, it picked a model that was missing from his list of deployments.

The cause was Claude Code 2.1.354, released on December 21, 2026, which changed the default model on Microsoft Foundry to Claude Sonnet 5.6. He can resolve it in either of two ways:

1. Deploy `claude-sonnet-5-6` in Microsoft Foundry, so that the new default exists for the team.
2. Set the environment variable `ANTHROPIC_DEFAULT_SONNET_MODEL` to a model that is already deployed, so that Claude Code uses it for Sonnet.

The first option gives developers Sonnet 5.6. The second suits him if he would rather keep the current deployments for now.